### Per-chunk read timeouts in a Managed Agents poller

A per-chunk read timeout is a timer that restarts whenever a byte arrives. Both `timeout=(5, 60)` in `requests` and `httpx.Timeout(120)` in `httpx` behave this way, so neither limits the total duration of a call. In a hand-rolled Python loop that polls Claude Managed Agents events, a response that trickles in slowly keeps resetting the timer and can block forever. A hard wall-clock deadline has to be added separately: track `time.monotonic()` at the loop level and exit explicitly, or wrap the work in `asyncio.wait_for()`.